Before writing any application code for a geography quiz game, a solo developer wants to send Claude one question from the terminal and look at what comes back.

A basic cURL request to the Claude Messages API does this. Its JSON body has three fields: `model` names the model, `max_tokens` sets the token limit for the reply, and `messages` is an array of objects that each have a `role` and a `content`. With his key in the environment variable `ANTHROPIC_API_KEY`, he runs:

```bash
curl https://api.anthropic.com/v1/messages \
  -H "Content-Type: application/json" \
  -H "x-api-key: $ANTHROPIC_API_KEY" \
  -H "anthropic-version: 2026-10-21" \
  -d '{
    "model": "claude-opus-5-6",
    "max_tokens": 16000,
    "messages": [
      {"role": "user", "content": "What is the capital of France?"}
    ]
  }'
```

The `-d` flag passes the body. Here the model is `claude-opus-5-6`, and the array holds a single message whose role is `user`. To test another quiz question he changes only the `content` string.